**Fields returned by `get_session_info()`**

The object that `get_session_info()` returns in the Claude Agent SDK for Python (v0.1.51 and later) describes one stored session. Among its attributes are `session_id`, `summary`, `first_prompt`, `created_at` and `file_size`. The `created_at` field is a timestamp in milliseconds, and `file_size` is measured in bytes.

```python
from datetime import datetime
from claude_agent_sdk import get_session_info

info = get_session_info(session_id, directory="/path/to/project")
print(f"Session: {info.session_id}")
print(f"Summary: {info.summary}")
print(f"First prompt: {info.first_prompt}")
print(f"Created: {datetime.fromtimestamp(info.created_at / 1000)}")
print(f"Size: {info.file_size:,} bytes")
```